**`GOOGLE_CLOUD_PROJECT` and platform selection in `ant`**

`GOOGLE_CLOUD_PROJECT` is a variable that can supply the project ID for Claude Models on Google Cloud (Anthropic managed), but by itself it doesn't make the `ant` CLI use that platform. `ant` (use 1.43.0 or later) selects the platform when the project, workspace ID or location is set through the platform's own settings, whether by variable or by flag.

```bash
export GOOGLE_CLOUD_PROJECT="my-project"            # alone: doesn't select it
export ANTHROPIC_GOOGLE_CLOUD_PROJECT="my-project"  # selects it
```